A freelance developer named Tomasz is reviewing the partner-built Zoom plugin for Claude, found in Anthropic's knowledge-work-plugins repository. He wants to know which phrases are tied to its material on always-open event streams, and whether that material is meant as a first stop.

It is not meant as a first stop. The `setup-zoom-websockets` skill calls itself background reference for persistent Zoom event streams. It tells Claude to prefer workflow routing first and to use the file when WebSockets, which hold a connection open, are plausibly better than webhooks, which deliver each event by HTTP POST. The skill declares five trigger phrases:

```yaml
triggers:
  - "zoom websockets"
  - "websocket event subscription"
  - "persistent zoom events"
  - "low latency zoom events"
  - "zoom websocket connection"
```

Tomasz can therefore read the skill as a follow-up reference that comes after routing, for cases where WebSockets look like the better choice.